Counting images before a rollout, a developer at an escape-room booking service comes up one short. The plan lists a proxy, a client and a setup piece for the Claude connection, but only two container images turn up. Nothing is missing. In release 3.0.0 of the MCP tunnel stack for Claude Enterprise, released December 15, 2026, the proxy image `tunnel-gateway` also ran the setup component. The release consisted of the Helm chart `tunnel` at `3.0.0`, the proxy image `tunnel-gateway` at `v1.0.0` and the tunnel client image `tunnel-client` at `v0.4.9`, with no third image listed for setup. The developer can update the plan so that the proxy and setup rows point at the same image:

```text
tunnel-gateway  v1.0.0
sha256:c146ff0fe686494319ef97252d598165e0ae04f75ab0be15b1639bb4db176593
```